**A turn-scoped message that never renders in composed history**

A turn-scoped system message (`clear_at: "next_user_message"`, Claude Messages API beta `mid-conversation-system-clear-at-2026-08-21`) is already cleared if hand-written history continues past it:

```json
[
  { "role": "user", "content": "Name a color." },
  { "role": "system", "clear_at": "next_user_message", "content": "One word only." },
  { "role": "assistant", "content": "Blue" },
  { "role": "user", "content": "Name a fruit." }
]
```

The model never sees "One word only." In few-shot examples or imported transcripts, unset `clear_at` so the text renders on every request, or omit the message. A conversation resent with thinking blocks that Claude returned is different: each message stays exactly as it was, including `clear_at`.